# Incident review: a minimal type change widened what an agent could do

**Summary.** A team moved its invoice-processing agent, built on Claude Managed Agents (beta) with the Python SDK, off the older `coordinator` type. The intent was an agent that stayed cheap and used two fixed workers. The saved configuration allowed much more.

**What was sent in `agents.update()`:**

```python
multiagent = {
    "type": "multiagent_20261001",
    "subagents": {"type": "enabled", "predefined_agents": [parser.id, totals.id]},
}
```

**Cause.** Changing the type replaces the entire `multiagent` block, and every omitted member falls back to its default. Two defaults mattered:

- `workflows` is enabled by default on `multiagent_20261001`. The agent could now start dynamic workflow runs, background programs that run many agents, each of which uses tokens.
- `subagents.inline_agents` is also on by default. The agent could delegate to agents it defined itself, which run on the coordinator's model with all its tools.

**Why early checks missed it.** Testers reopened sessions created before the update. Existing sessions keep the old block, so they still reflected the `coordinator` setup.

**Fix.** The complete block went out in a single update:

```python
multiagent = {
    "type": "multiagent_20261001",
    "subagents": {
        "type": "enabled",
        "predefined_agents": [parser.id, totals.id],
        "inline_agents": {"type": "disabled"},
    },
    "workflows": {"type": "disabled"},
}
```

Disabling `subagents.inline_agents` restores the listed-agents-only limit. Workflows stay off only because `{"type": "disabled"}` is written out.

**If workflows are enabled later.** The limit has to be repeated under `workflows`: set its `inline_agents` to `{"type": "disabled"}` and name both workers in `workflows.predefined_agents`, since a workflow does not draw on the roster.